To judge a generated check for understanding on the quality of its items, its misconception-based distractors and its teacher guide, the anthropics/k12-teacher-skills evals supply `math.csv` in `k12-check-for-understanding/rubrics/`. For lesson preparation, two things are assessed, the prep conversation and the prep note meant only for the teacher, and the rubric that covers them is `internalization.csv`, kept in `k12-lesson-prep/rubrics/`.